Entity scoring in the knowledge graph evaluation of Anthropic's claude-cookbooks repository rests on canonicalized names. An extracted entity is a true positive when its canonicalized name matches a gold entity, meaning a hand-labeled one, in the same document. Canonicalization does two things: it lowercases the name, and it maps known surface-form variants through `data/alias_map.json`. Under that mapping, "National Aeronautics and Space Administration" becomes "nasa".